Teams using the Anthropic managed offering of Claude Models on Google Cloud should check feature support early, because not every feature works there. After that check, setup covers credentials, settings and the choice of SDK client. For this Anthropic managed offering on Google Cloud, the client to use is `AnthropicGoogleCloud`.